Moody's, a North American financial services company using Claude Platform, cut credit memo prep time from 40 hours to 2 minutes with Claude-built agents, according to Anthropic's enterprise page, which gives the gain as 1,200× faster. The company said: "As AI becomes the interface for decisions, trust becomes the standard. Moody's decision-grade connected intelligence is key to unlocking AI for high-stakes credit and compliance decision-making."